For a change that reaches across a whole codebase, you can order the work so that Claude Code locates everything first and edits second. Moving from an old logging API to a structured logger uses the wording `identify every place that needs to change, then make the changes`. Replacing "Sign up free" with "Start free trial" adds `show me each one in context` and the exclusion `leave tests and the changelog alone`. These are the prompt library's "Migrate a pattern across the codebase" and "Find and update copy across the codebase".